**One loop variable in C#, two in Go**

Seeing every message produced while tools run automatically takes a loop whose shape depends on the language. For the beta tool runner in Claude's Go SDK, each iteration delivers a pair, and the code inspects the error half before using the message. The expression that supplies those pairs is `runner.All(ctx)`, where `ctx` is a context. The Claude C# SDK yields just the message, asynchronously, and the statement for consuming it is `await foreach`, applied to the runner itself.

```text
Go:  for message, err := range runner.All(ctx)
C#:  await foreach (var message in runner)
```